If a Claude agent eval gives different scores depending on the order in which cases run, leftover state is one possible cause. Git history, cached results, env vars, rows or files that survive from an earlier run can hand the agent hints, and they can carry one case's side effects into the score of another. The remedy is to begin every (case, rep) pair, meaning each repetition of each case, in a fresh environment. This practice is called per-trial isolation.